Tomás's Claude Code mod submits follow-up prompts happily at his terminal, but in the nightly scripted job the follow-ups silently never start. He logs the result and sees `{ drop: 'the run reached its --max-turns limit' }`.

In a `claude -p` run or an Agent SDK session, the run itself can refuse a mod's calls to the mods API. The shape of the refusal depends on the call, and `<reason>` holds the cause:

- `$.prompt.submit` resolves with `{ drop: '<reason>' }` and queues no prompt.
- `$.command.run` rejects with an error whose message ends with `<reason>`.
- `$.agent.spawn` resolves with `{ deny: '<reason>' }` and starts no subagent.

Because two of these resolve rather than throw, Tomás has to read the `drop` or `deny` field, and catch the error for commands. The reason text tells him what to do next, since some reasons clear later and others return on every retry.